A legal operations manager is rolling out Claude tooling to two groups: lawyers employed inside a single company, and outside lawyers who serve many clients. She asks whether per-client separation is something everyone gets from the start.

In the product-legal plugin of Anthropic's `anthropics/claude-for-legal` repository, that separation comes from matter workspaces, which keep each client's or engagement's context apart. They are off by default. In-house users run at practice level only, working from the plugin's practice-level CLAUDE.md, the practice profile stored at `~/.claude/plugins/config/claude-for-legal/product-legal/CLAUDE.md`.

Matter workspaces can be turned on in two ways. They turn on at cold-start, the plugin's first-run interview, for users in private practice. They can also be enabled by editing the `## Matter workspaces` section in the practice-level CLAUDE.md. Her in-house group therefore needs no change, while the outside lawyers have either route.